# How to confirm the model before a QuickDesign UGC video run

These steps come from `pipelines/ugc-video.md` in the QuickDesign skill of anthropics/claude-plugins-community. That document presents itself as the official way to make talking-avatar and UGC promo videos with `@quickdesign/cli`, the QuickDesign CLI, and it covers spoken-script videos of any total length.

1. **Query the model registry.** For non-trivial requests, the agent should run this pre-flight check:

   ```bash
   quickdesign video models | jq '.data[] | select(.slug | contains("r2v") or contains("v2v"))'
   ```

2. **Read the result.** The default is `seedance-2.0-r2v`, Seedance 2.0 reference-to-video. Should it have disappeared from the list, the agent picks the closest replacement. The rest of the pipeline still holds: only the syntax details in `../models/seedance-2.0-r2v.md` need adjusting, or a new model card has to be added.

3. **Ignore length as a factor.** A short single-shot script stays on R2V. The skill argues that one `--reference-image` passed to R2V does for the user the same thing as `--image` passed to the image-to-video model `seedance-2.0-i2v`, while preserving `@Image1`, `--reference-audio` and multiple `--reference-image` inputs. It permits i2v in two cases: the user explicitly opts in, or `seedance-2.0-r2v` is not in the registry. The override is never made silently.

4. **Ask when several models fit.** With more than one viable model, the agent puts the trade-off to the user through the `AskUserQuestion` tool instead of choosing alone. The option `seedance-2.0-r2v` comes first and is marked `(Recommended)`. The i2v variant of Seedance 2.0 appears among the options only if the user named it.